**Q: Can I jump to page 3 of a session's threads with `page=3`, or step back a page? This is Managed Agents on Bedrock.**

No to both. In the beta Managed Agents API on Amazon Bedrock, the List Session Threads endpoint has an optional `page` query parameter, but it takes a cursor, not a page number. The value is an opaque string that you copy from the `next_page` field of an earlier response, and pagination only moves forward.

Start with a request that omits `page`, read `next_page` from the result, and send that value in the next call:

```
/anthropic/v1/sessions/$SESSION_ID/threads?page=$NEXT_PAGE
```

Here `$NEXT_PAGE` holds the cursor from the previous response. To reach the third page, follow the cursor twice from the first.